**Reference: tool names in the Crustdata plugin for Claude**

The Crustdata plugin in the Claude marketplace has tools whose names all begin with `crustdata_`. The table sorts them by subject.

| Subject | Tools |
|---|---|
| People search | `crustdata_people_search_db_v2`, `crustdata_people_search_live_v2`, `crustdata_people_search_semantic`, `crustdata_people_search_researchers`, `crustdata_people_search_developers` |
| People enrichment and identification | `crustdata_people_enrich_v2`, `crustdata_people_contact_enrich`, `crustdata_batch_person_contact_enrich`, `crustdata_person_identify`, `crustdata_github_enrich` |
| Companies | `crustdata_company_search_db_v2`, `crustdata_company_search_v2`, `crustdata_company_search_semantic`, `crustdata_company_search_by_technology`, `crustdata_company_enrich_v2`, `crustdata_company_identify_v2`, `crustdata_company_technographics`, `crustdata_employee_reviews` |
| Jobs | `crustdata_job_search`, `crustdata_job_search_live` |
| Social posts | `crustdata_social_post_search`, `crustdata_social_posts_by_keyword_v2`, `crustdata_social_posts_v2`, `crustdata_get_twitter_posts` |

Several names run in parallel between people and companies. Each side has a search ending in `_db_v2`, a search ending in `_semantic` and an enrichment tool ending in `_enrich_v2`. The identify tools differ in form: the one for people is `crustdata_person_identify`, singular and without a version suffix, whereas the one for companies is `crustdata_company_identify_v2`.

The word "live" appears in two names, `crustdata_people_search_live_v2` and `crustdata_job_search_live`. Only `crustdata_batch_person_contact_enrich` carries the word "batch." Two names mention an outside platform, GitHub in `crustdata_github_enrich` and Twitter in `crustdata_get_twitter_posts`. In the company group, `crustdata_employee_reviews` is the one name without the word "company," and in the social group, `crustdata_get_twitter_posts` is the one without the word "social."